**Q: In the funnel query from Anthropic's data plugin, the `NULLIF` is there so an empty step doesn't cause a divide-by-zero, yes?**

Yes. The funnel analysis pattern in the plugin's `sql-queries` skill first flags each step per user with `MAX(CASE WHEN event = '...' THEN 1 ELSE 0 END)`, grouped by `user_id`, and then sums those flags. Conversion from one step to the next is 100.0 times the next step's sum divided by the previous step's sum, rounded to one decimal place. Wrapping the denominator in `NULLIF(..., 0)` guards against division by zero. The first two steps look like this:

```sql
WITH funnel AS (
    SELECT
        user_id,
        MAX(CASE WHEN event = 'page_view' THEN 1 ELSE 0 END) as step_1_view,
        MAX(CASE WHEN event = 'signup_start' THEN 1 ELSE 0 END) as step_2_start
    FROM events
    WHERE event_date >= CURRENT_DATE - INTERVAL '30 days'
    GROUP BY user_id
)
SELECT
    COUNT(*) as total_users,
    SUM(step_1_view) as viewed,
    SUM(step_2_start) as started_signup,
    ROUND(100.0 * SUM(step_2_start) / NULLIF(SUM(step_1_view), 0), 1) as view_to_start_pct
FROM funnel;
```